**Creating, changing and removing an Asana project**

Changing an Asana project through the REST API means sending only the fields that differ, nested under `data`, to `PUT /projects/{project_gid}`. Removal uses the same path with `DELETE`. For a list, a caller passes `workspace` or `team`, plus the boolean `archived` if wanted, to `GET /projects`. Anthropic's asana-api skill (claude-tag-plugins repository) lists these body fields for a new project:

```
data: name, workspace (or team), notes, public, color, default_view
```

They are sent to `POST /projects`.